Three conditions keep the Admin API's External Storage (customer-owned storage) setup requests from erroring: your organization has access to the Enterprise Frontier Safeguards beta, each request sends the beta header, and any access token you use has the `org:admin` scope. The attach and detach requests show a forgotten header in their own way, by rejecting a field as not valid. If you already have access and send the header but still see that rejection, your Anthropic account team is the next stop. The field the error names is `inference_data_privacy`.